A veterinary nurse has an idea for software that would help clinics, but she keeps telling friends she is "not the type who starts a tech company" because she cannot code. Anthropic's "The founder's playbook: Building an AI-native startup" speaks to that doubt in Chapter 02, "What it means to be a founder is changing". The chapter argues that founders used to be defined by what they could do: technical founders wrote code, and non-technical founders ran business ops and closed deals. In Anthropic's view, that division no longer holds. The models, systems and AI agents available to founders in 2026, the playbook says, have dissolved the wall between "people who can build" and "people with ideas worth building." By that argument, the nurse's lack of coding skill no longer places her on the wrong side of the line.